After reading a long review of a vendor agreement, a solo trademark and copyright lawyer asks the practical question: what now? She wants her choices laid out, and she wants to make the choice herself.

The ip-clause-review skill in Anthropic's claude-for-legal ip-legal plugin tells Claude to end its output with a next-steps decision tree, a set of options for what to do after the review. The tree follows the `## Outputs` section of the practice profile, the CLAUDE.md file that describes her practice. It has five default branches: draft the X, escalate, get more facts, watch and wait, and something else.

Those five are "a starting point, not a lock-in." Claude is told to customize the options to what the review just produced, so the branches should fit her vendor agreement's findings. The skill states the division of labor plainly: "The tree is the output; the lawyer picks."